`skills.max_name_chars` and `skills.max_description_chars` limit two fields of a skill's `SKILL.md` file on a self-hosted Claude Managed Agents server. `skills.max_name_chars` (`CMA_SKILLS__MAX_NAME_CHARS`) sets the longest allowed `name`, defaulting to `64` with a maximum of `255`. `skills.max_description_chars` (`CMA_SKILLS__MAX_DESCRIPTION_CHARS`) sets the longest allowed `description`, defaulting to `1024`.